A controller asks Claude to fill in her company's forecast template and expects to see profitability percentages and debt ratios in the result. Her request mentioned neither, and the template has no place for them. Under the 3-statement-model skill in Anthropic's anthropics/financial-services repository, Claude is told to leave both out in that case.

The skill makes margin analysis and credit analysis conditional. Each is performed only if the user prompts for it or the template explicitly requires it, and Claude skips it if no prompt is given. To get them, the controller has to ask. Margin analysis is then calculated and displayed on the Income Statement tab, and the credit and leverage metrics are calculated and displayed on the Balance Sheet tab.